**Q: I'm new to administering Claude Desktop. Can I set up a project once, with instructions already written, and have it show up for everybody?**

Yes, in Claude Desktop on third-party platforms (3P) version 20.10192.0 or later. You prepare the project, including the instructions that Claude should follow, and list it in the `managedProjects` configuration key. The app then adds it to every user's projects.

Order matters in the rollout. Update your devices first and add the key afterward, because versions of Claude Desktop before 20.10192.0 don't recognize `managedProjects`. The key takes a list, so you can hand out several ready-made projects, such as one that drafts release notes in your company's format.